**What secrets does a Claude Managed Agents session need, and when?**

Gather credentials when setting up the session, which is a single run of the agent, once its config is final. Three kinds come up. A mounted repository takes an `authorization_token`. An API key used by the job becomes an `environment_variable` credential. Every declared MCP server gets its own credential through `vaults.credentials.create()`. That call adds to a vault, the credential store in Claude Managed Agents, which can be an existing one or a new one from `vaults.create()`.